Portfolio-rebalance-review, a skill in Anthropic's Claude for Financial Advisors plugin, re-keys holdings before saving them by resolving every position through the analytics platform's security search, in one batched call and not one call per ticker. A `unique` result goes ahead by its CUSIP. An `ambiguous` or `none` result is never guessed and never silently dropped. Claude offers either a proxy security the advisor names or explicit exclusion, with the portfolio total visibly reduced by that position's value and the adjusted total recorded in the Data Note.